**Claude apps gateway exits at boot with a Postgres timeout**

A connection timeout to Postgres while Claude apps gateway is starting on AWS points to the network between the gateway and its Amazon RDS database. First compare VPCs: the service belongs in the one that holds the DB subnet group, and running it elsewhere produces the timeout. Then inspect the security group attached to the database. It needs to admit traffic from the gateway's security group on port 5432, so add that rule if it is absent.